# How Claude Code orders mods: `prependPlugins` and `appendPlugins`

A mod is a Claude Code plugin that runs code inside Claude Code with the permissions of the user who installed it. At set points, such as before a tool runs, Claude Code fires an event and hands it to each mod in turn. Two keys in managed settings place an organization's mod in that chain. Each takes mod ids written as plugin name, `@`, marketplace name, for example `acme-guard@acme-tools`.

**`prependPlugins`** puts the mod on the outside of the chain. It receives an event before any user's mod does and sees the event's result after the users' mods finish. From that position it can change the event, refuse it, or skip the users' mods. On Claude Code v2.1.323 or later, an administrator should check that the mod's hooks still reach other mods' controls and drawings. A `ui.focus` hook, for instance, needs a wider matcher to receive other mods' `$.ui.focus` calls.

**`appendPlugins`** puts the mod behind every user's mod. It sees only the events those mods pass on, and in whatever form they pass them.

Three rules limit what the lists do:

1. A managed `prependPlugins` list replaces the default list. The built-in guard, a policy mod that Claude Code loads ahead of user-installed mods, stays only if the list names `sec-default@builtin`. Because the guard ships with Claude Code, it needs no `enabledPlugins` entry.
2. In managed settings, an id takes effect only when its plugin meets the conditions for an organization's mod. Claude Code skips any other id.
3. A repository's settings file can't set either list. Claude Code ignores both keys there, so an organization sets them in managed settings.